**What `ncr-writeup` outputs besides the NCR**

The `ncr-writeup` skill of Claude for Manufacturing produces six outputs in addition to the nonconformance report (NCR) document. The containment plan lists actions by location, ordered by urgency, with owners blank. The recurrence finding covers prior related records and whether the previous fix held. An escape notification draft for the customer is included when applicable. The structured NCR is in exactly the shape that `root-cause-capa` consumes, with no transformation. The register row appears on every run, stored or not, and the Quality Register is updated in place.